**Design note: why the browser container needs an egress policy**

*Context.* An agent uses the browser toolset from Anthropic's Python or TypeScript SDK, which is in beta. Claude directs the browser through a driver we write, and the browser runs in a container.

*Problem.* Checks written in application code each have a limit. The URL policy (`url_policy` in Python, `urlPolicy` in TypeScript) judges only the address given to `navigate`. Links Claude clicks, forms it submits, redirects, and the scripts and images an approved page loads can all reach hosts the policy would refuse. Request interception in the driver catches more, yet it can't observe every request. The policy also never learns where a name resolves.

*Decision.* The container's network enforces an egress policy, a set of rules for outbound traffic, which handles both unseen requests and name resolution:

- Link-local and private ranges are blocked for IPv4 and for IPv6. The cloud metadata address `169.254.169.254` falls under this rule.
- Outbound connections go only to hosts that the task requires. Where rules match on IP address, the permitted hostnames are resolved at container start.
- DNS traffic may go to the container's resolver and nowhere else.

*Known limit.* The place of enforcement matters. A Kubernetes NetworkPolicy or a cloud firewall operates outside the browser's container and has no view of loopback traffic inside it. If those are the only rules, a page can contact whatever listens on loopback. A DevTools port is one such listener, and it reveals the browser's open tabs together with the address that controls each tab. Loopback must therefore not be counted as protected by external rules.